New AI use case decisions are meant to be recorded under "Use case registry" in the file `~/.claude/plugins/config/claude-for-legal/ai-governance-legal/CLAUDE.md`. Each addition is one four-column row that describes the use case, marks it Approved, Conditional or Never, lists any conditions, and gives a reason when the mark is Never:

```
| [Use case description] | [Approved/Conditional/Never] | [Conditions if any] | [Reason if Never] |
```

Claude is told to propose rows in this shape by the use-case-triage skill of the ai-governance-legal plugin, found in Anthropic's claude-for-legal repository.